Tomasz maintains build pipelines and has been handed an image called `research-agent`. He knows it contains a web server, and he worries that a pipeline step launching it would sit there listening forever instead of finishing.

The image comes from the Claude Cookbook recipe "Hosting your agent", which wraps a Python agent built on the Claude Agent SDK. Its startup script, `entrypoint.sh`, looks for a `serve` argument. When that argument is absent, `run_once.py` takes over: it calls `research_agent.agent.send_query()` with the value of `$PROMPT` and then exits with code 0.

Tomasz therefore leaves `serve` off the command and sets the prompt:

```bash
docker run --rm --env-file hosting/.env \
  -e PROMPT='Summarize recent news on AI agents.' \
  research-agent
```

The agent answers once, prints its result and the container stops, so the pipeline can move on to its next step.